The team behind an insurance-claim summarizer wants real numbers on how slow their Claude API integration is, but the testing budget for the month is gone. Their server has been writing a timestamp for every call and saving the `usage` object that comes with each response.

Those records are enough to start. Per-call timestamps and `usage` objects give real latency figures with no extra API spend, since the calls were already made. The step that makes them useful is rolling them up per task: if one claim summary takes several model calls, the team groups those calls together and looks at the claim as a whole. The goal of latency work is a shorter time per completed task, so the claim is the unit to measure. Of the three sources for locating the wait, these logs are the cheapest, ahead of reading the code and a billed baseline run.